**Trading cloud features for BAA coverage in Claude Enterprise**

Claude Code cloud sessions, Claude Code Remote Control, and Cowork in the cloud are examples of cloud features that become unavailable when a HIPAA-enabled Claude Enterprise organization extends its Business Associate Agreement (BAA) to local use. In return, the BAA covers Claude Code in the terminal and the Claude Desktop Code tab, plus Cowork in Claude Desktop. This results from the HIPAA configuration for Claude Code (local mode) and Cowork (local mode), which currently requires an Anthropic account team. The Primary Owner applies it and cannot remove it later.